A `403 Forbidden` reply from Claude in Microsoft Foundry has a permissions explanation to check: your Azure account might lack the necessary access. The fix is in Azure role-based access control (RBAC). Make sure the account has an appropriate role assigned, for example **Cognitive Services User** or **Foundry User**, for the Foundry resource that it calls.